**Stopping Claude Code from launching on an unapproved version**

An organization can have Claude Code decline to launch if the installed version falls outside an approved range. Versions that are too old are blocked with `requiredMinimumVersion`, while versions that are too new are blocked with `requiredMaximumVersion`. Each key is managed-only: the organization deploys it through managed settings, and it has no place in `~/.claude/settings.json`, `.claude/settings.json` or `.claude/settings.local.json`.